Mei-Ling leads a two-person team preparing an app for listing with Anthropic, and she keeps a checklist of rules to verify before submitting. She has read the submission terms carefully and wonders whether that one document is the whole rulebook. It is not. The Anthropic Software Directory Terms have the submitter warrant that the software, along with its ordinary, intended use, complies with all applicable laws and regulations and does not violate Anthropic's Software Directory Policy. That policy is a separate document, currently available at https://support.claude.com/en/articles/13145358-anthropic-software-directory-policy, and it may be updated from time to time. Her checklist therefore needs two more lines: one confirming the app and the way people are meant to use it are lawful, and one confirming both against the Software Directory Policy.